**Decision guide: which VillageSQL skill fits the job?**

VillageSQL Skills, a Claude marketplace plugin for VillageSQL (MySQL with extensions), ships three skills named `vsql-docs`, `vsql-extension-builder` and `vsql-install-server`. It also includes Villagesql Docs, a component that connects to villagesql.com. The right skill depends on what the user is trying to do.

**The user has a question about how something works.** Choose `vsql-docs`. It fits questions about a VillageSQL feature, extension, SQL statement, system variable or error message, and it draws its answers from the documentation published at villagesql.com/docs.

**The user needs a running server on this machine.** Choose `vsql-install-server`. The skill picks an install path from installer, Docker or source, then starts the server and connects. As proof that the server works, it loads a bundled extension and calls one of its functions.

**The user wants a new extension.** Choose `vsql-extension-builder`. After installing the plugin, the user invokes the skill with a description:

```
/vsql-extension-builder Build a JSON path query extension for MySQL
```

Phase 0 begins automatically. There the user describes the extension and confirms the environment.

**The user wants to bring over an existing PostgreSQL extension.** The skill is again `vsql-extension-builder`, this time with a porting prompt:

```
/vsql-extension-builder Port the pg_trgm trigram extension from PostgreSQL to MySQL
```

That prompt activates the PostgreSQL porting guide, and the skill walks through the adaptation.